# How to update tool settings when moving from Claude Mythos 5 to Claude Mythos 5.2

Claude Mythos 5.2 is available only to organizations verified through Anthropic's verification programs. Once your organization has access, these steps prepare Messages API code that uses tools.

**1. Change the model ID.** In Python:

```python
model = "claude-mythos-5"  # Before
model = "claude-mythos-5-2"  # After
```

**2. Stop forcing tool calls.** A forced tool choice is a `tool_choice` of type `any` or `tool`. Claude Mythos 5.2 answers either one with a 400 error. Send `auto`, tell the model explicitly to call the tool, and set `strict: true` on the tool definitions. JSON outputs are the other replacement.

```python
tool_choice = {"type": "any"}   # Before: 400 error on claude-mythos-5-2
tool_choice = {"type": "auto"}  # After: add an instruction and strict tools
```

**3. Check for customer-managed encryption keys (CMEK).** In a CMEK organization, Claude Mythos 5.2 offers neither strict tool use nor JSON outputs. Keep `auto` and the explicit instruction from step 2, and have your own code validate each tool input.

**4. Replace the older computer use tool.** Declaring `computer_20251124` to Claude Mythos 5.2 produces a 400 error everywhere except Amazon Bedrock. Declare `computer_toolset_20260801` in its place, and revise the agent loop so that it works with the toolset.

**5. Update the advisor.** The advisor tool, which is in beta, pairs the model running the request (the executor) with a second model (the advisor). When Claude Mythos 5.2 is the executor, the advisor's `model` must be `claude-mythos-5-2` or `claude-fable-5-2`, so change both names together.